**The List Invites endpoint in the Claude API**

The Claude API lists an organization's invites through one call, List Invites. It is a `GET` request to `/v1/organizations/invites`, and the full URL is `https://api.anthropic.com/v1/organizations/invites`.

A minimal request needs no query parameters. The documented example sends an `anthropic-version` header, which is optional for this endpoint, and authenticates with a bearer token in the `Authorization` header:

```bash
curl https://api.anthropic.com/v1/organizations/invites \
    -H 'anthropic-version: 2026-10-21' \
    -H "Authorization: Bearer $ANTHROPIC_API_KEY"
```

Six query parameters shape the result, and every one of them is optional. They fall into two groups. Three control pagination, meaning how the list is split into pages: `after_id`, `before_id` and `limit`. The other three filter which invites come back: `email`, `roles[]` and `statuses[]`.

Because the request above sets no `limit`, the page size is the default of `20` items. A caller can choose any page size from `1` to `1000`.

The response is an object with four fields:

| Field | Type | Content |
|---|---|---|
| `data` | array of `OrganizationInvite` | The invites on this page |
| `first_id` | string or null | The first ID in `data` |
| `last_id` | string or null | The last ID in `data` |
| `has_more` | boolean | Whether more results exist in the requested page direction |

An organization with more invites than the page size receives only part of its list from one call, and `has_more` is the field that reveals whether further results remain.